At a conference for school technology coordinators, an attendee hears colleagues mention an AI tool made specifically for working with student records, and he wants to know what it is and who makes it. The tool is Solara, from the K-12 education company Panorama. Anthropic's case study on Panorama describes the Solara platform as "a purpose-built generative AI tool that processes student data while maintaining privacy compliance." Solara is powered by Claude, which Panorama uses in Amazon Bedrock. It is one of several Claude-powered capabilities on Panorama's educational platform, listed alongside dynamic data summaries, pattern recognition and strategic recommendations for educators.